Setting `speed: "fast"` is not enough by itself when a Messages API request targets Claude Opus 5. The call also has to carry a beta header, `fast-mode-2026-02-01`, and access has to be arranged beforehand through your account manager. These conditions belong to fast mode, Claude's option for higher output tokens per second at premium pricing, which is in research preview for Claude Opus 5 on the Claude API.